# Reading the agent toolset entry in Claude Managed Agents

An agent in Claude Managed Agents is the object that holds `model`, `system` and `tools`. A minimal definition in the Anthropic TypeScript SDK, created through the beta namespace, looks like this:

```typescript
const agent = await client.beta.agents.create({
  name: "Coding Assistant",
  model: "claude-opus-5-6",
  tools: [
    {
      type: "agent_toolset_20260401",
      default_config: { enabled: true, permission_policy: { type: "auto" } },
      configs: [
        { name: "web_fetch", enabled: false },
        { name: "web_search", enabled: false },
      ],
    },
  ],
});
```

The single `tools` entry has type `agent_toolset_20260401` and is configured in two layers. The first is `default_config`, which supplies the default values of `enabled` and `permission_policy`. The second is `configs`, an array whose items address one tool each by `name`. Here the default enables tools, and two items switch off `web_fetch` and `web_search`.

Those two exceptions are deliberate. Web tools should be enabled only when the job, as it was described, needs the web. An agent with a general-purpose or open-ended job keeps them off. An assistant building such an agent for someone should tell that person how to switch them on, which means setting `enabled` to `true` on the tool's item.

The permission policy has a consequence for the application. Under `auto`, a tool call may pause until it is approved, and the event loop that reads the session's stream gives the answer. If no person is watching the run, the loop should reply `deny`. It should never reply `allow` to every paused call.

A session that needs different tools can use the `agent_with_overrides` form of its `agent` field, which changes them for that one session.